**What's the shell recipe for passing my Anthropic CLI login to an SDK script?**

Use the `--env` output of `ant auth print-credentials`:

```sh
unset ANTHROPIC_API_KEY
set -a; eval "$(ant auth print-credentials --env)"; set +a
python my_script.py
```

The command emits .env format, setting `ANTHROPIC_AUTH_TOKEN`, plus `ANTHROPIC_BASE_URL` if the profile has one. Those are bare `KEY=value` lines with no `export`, so `set -a` is what auto-exports them to child processes, where the SDK picks up the token. The `unset` goes before the `eval` for a reason: when `ANTHROPIC_API_KEY` and `ANTHROPIC_AUTH_TOKEN` are both set, the API key wins over the token.